`enforcement_actions` and its one-value summary, `enforcement_status`, report the restrictions and bans that Anthropic has open on a Claude Platform user profile (the record you create for an end customer). Anthropic sets both fields. Include either one in a create or update request and the API answers with a `400`. Neither field is the place for your own judgment about the account: a suspension that you impose belongs in `external_user_details.account_status`, which is a separate field.